**"Multiagent: coordinate a specialist team"**

Mark Nowicki's Claude Cookbook recipe (May 2026) uses the multiagent coordinator config of Claude Managed Agents to build a heterogeneous team. A coordinator runs three specialists, each with a scoped toolset: a web-search researcher, a file-reading librarian and a rules-based pricer. Together they assemble a sales proposal. The coordinator also consults an advisor entry before writing. Topics include the `multiagent` field, the `thread_created` and `thread_message_received` event types, and per-role tool scoping.